**I'm porting Messages API code from the Claude API to Microsoft Foundry. I just keep `speed: "fast"` in the request, correct?**

No, remove it. On Microsoft Foundry, fast mode (the same model with faster inference) has its own model IDs, which end in `-fast`, and the deployment sets the speed. The fast mode model ID for Claude Fable 5.2, for example, is `claude-fable-5-2-fast`.

Send each fast request to a deployment of the fast mode model and leave out `speed`. The rule applies to Microsoft Foundry (hosted on Azure), which offers Claude Opus 5.5, and to Microsoft Foundry (hosted on Anthropic), which offers Claude Fable 5.2 and Claude Mythos 5.2. To fall back to standard speed, retry on a deployment of the standard model.